**Fix now, fix later, or proceed as-is**

Fix now, fix later and proceed as-is are the three choices a user is offered once review of a new feature has finished. Before the question is asked, the results from the parallel `code-reviewer` agents are merged and the most severe issues are singled out. What happens to those issues then follows the user's answer. This decision point belongs to Quality Review, which is Phase 6 of the `/feature-dev` workflow in the Feature Development Plugin from Anthropic's claude-plugins-official repository.